**Write scopes that the Entra admin center can't revoke**

Some write permissions for the remote Microsoft 365 connector in Claude Desktop on 3P can be removed only with Microsoft Graph or PowerShell. These are the grants made to individual users, as opposed to approvals for the whole tenant, and the Microsoft Entra admin center can't revoke them. An administrator revoking write scopes checks for them as a separate step. They appear on the **Permissions** page of **M365 MCP Server for Claude**, under the **User consent** tab.